To learn who besides Anthropic handles its data, an organization using Claude Team or Enterprise can check the published list of cloud hosting, support, billing and similar vendors, which are called sub-processors. New ones come with advance notice, which Anthropic gives under its Data Processing Addendum. The place where Anthropic posts changes is the Anthropic Trust Center, and organizations can subscribe to its news feed.